Tomasz teaches a cloud workshop. His container image is uploaded, and he wonders what to run next and how to tell when the hosted agent can be used. For Anthropic's archived Long-Horizon Coding Agent demo, the LEARNINGS.md deployment checklist covers runtime creation and configuration with two commands:

```bash
make update-runtime-env AWS_REGION=<REGION>
make get-runtime
```

The first should always receive the target AWS region explicitly in place of `<REGION>`. LEARNINGS.md records a related mishap: a shell had `AWS_REGION` exported to a non-target region, CDK picked it up, and the deployment failed with VPC-not-found errors.

After the update, Tomasz runs `make get-runtime` and waits until the output shows `"status": "READY"`. The runtime in question is the AWS Bedrock AgentCore runtime that hosts the agent.